**A teammate's AWS script has a long model string beginning with `global.anthropic` and ending in `-v1:0`. That looks nothing like the Opus 4.5 name I use. Typo?**

It's probably correct. Amazon Bedrock gives Claude Opus 4.5 a Bedrock-style model ID, which differs from the one on the Claude API. Compare the script against the first line below:

```text
Amazon Bedrock: global.anthropic.claude-opus-4-5-20251101-v1:0
Claude API:     claude-opus-4-5-20251101
```

On Bedrock, Claude Opus 4.5 sits on the `bedrock-runtime` endpoint, and you call it through the InvokeModel API or the Converse API. Mention to your teammate that Claude Opus 4.5 is deprecated and retires on January 22, 2027, with Claude Opus 5.6 as its recommended replacement.